# Design note: an automated check for a plugin marketplace

**Goal.** A build job zips our plugin marketplace and sends it to the Validate Plugin Marketplace Archive endpoint of the Claude Plugins API, to learn whether it would synchronize into claude.ai. This works because we are a Claude Enterprise organization without HIPAA readiness enabled.

**Credential.** The job uses an Admin API key with `read:plugins`. The `write:plugins` scope is also accepted, while `read:org_audit` and `read:compliance_org_data` do not grant access.

**Pacing.** Archive and repository validation together allow 10 requests per minute per organization, so jobs queue their calls. Every call also counts toward the 300 per minute shared by Plugins API `GET` requests.

**Keeping results.** The `PluginMarketplaceValidationReport` is not stored and cannot be retrieved afterwards, and nothing appears on the Compliance API activity feed. The job therefore writes the response to its build log.

**Retries.** The job resends the same request later for the codes marked below. `manifest_error_code` identifies why nothing could be validated, and `error_code` in a `plugin_errors` entry identifies why one plugin would be skipped.

| Code | `manifest_error_code` | `plugin_errors` `error_code` |
|---|---|---|
| `marketplace_host_rate_limited` | retry | retry |
| `marketplace_host_server_error` | retry | retry |
| `marketplace_host_timeout` | retry | retry |
| `marketplace_host_unreachable` | retry | retry |
| `marketplace_repo_access_denied` | retry | retry |
| `marketplace_validate_deadline_exceeded` | retry | |
| `marketplace_validate_network_error` | retry | |
| `marketplace_sync_transient_fetch_budget_exhausted` | | retry |

Other codes usually point to something to fix, so the job fails and prints `manifest_error` or `error`. More codes may be added, and unknown ones take the same path. Retries are bounded, since `marketplace_validate_deadline_exceeded` can recur when plugin sources outside the marketplace are too many or too large.